An unfinished tool call should not be executed, and the beta tool runner in Anthropic's Go SDK leaves it alone. Consider a Claude API response that runs out of room midway through a request for `get_weather`. The runner, which automates the tool use loop, does not execute that partial call. The limit responsible for this kind of cutoff is `max_tokens`, written `MaxTokens` in the Go request parameters.